**Experienced dev, past the tutorials. Which Zoom Team Chat sample shows a complete app with real architecture?**

Zoom's `task-manager-sample` is the match. The sample selection guide in the Team Chat reference of the partner-built Zoom plugin for Claude says to choose it if you want a full CRUD application (create, read, update, delete), if you need complex state management, or if you want to see production architecture. The reference describes it as a full-featured task management application, rates the Node.js project Advanced, and lists task assignment, due date tracking, status management and persistent storage among its features. The code is at https://github.com/zoom/task-manager-sample.